**`process_tool_calls`: signature and exception branch (Python)**

`process_tool_calls(response: Message) -> list[ToolResultBlockParam]` is a Python pattern for running the calls of Claude Platform's computer use toolset, `computer_toolset_20260801`. It sets `failed = False` before looping over the response's blocks. While the flag is false, each call goes to your dispatcher, `handle_computer_action`, inside `try`/`except`:

```python
try:
    result["content"] = handle_computer_action(block.name, block.input)
except Exception as err:
    result["content"] = f"Error: {err}"
    result["is_error"] = True
    failed = True
```

An exception changes three things: the `content`, the `is_error` field, and the flag that makes later calls in the turn get skipped.